# Monthly budget checklist for Claude Platform on AWS

Run this review in the standard Claude Console at `platform.claude.com`, after signing in from the AWS Console.

- [ ] **Verify the organization.** The **Account managed by AWS** indicator should be at the bottom-left of the sidebar. The Console is scoped to your Claude Platform on AWS organization and offers usage analytics, cost breakdowns, rate limit visibility, and workspace management, plus pages for files, Agent Skills, batch jobs, and Claude Managed Agents resources.
- [ ] **Note the AWS-side figure.** AWS Cost Explorer reports an aggregated Claude Consumption Unit (CCU) line item, and AWS Marketplace manages invoicing.
- [ ] **Break the cost down.** The **Cost** page divides spending by model and by workspace.
- [ ] **Read it by region.** A workspace is bound to one AWS region, and usage, quotas, cost, files, batches, and Skills all roll up by workspace. Workspace figures therefore give you per-region breakdowns.
- [ ] **Compare token volume.** The **Usage** page reports tokens by model, workspace, and dimension. Very recent requests may be missing, since data can take a few minutes to appear.
- [ ] **Include Claude Code.** The Console has no **Claude Code** page on this platform, so view that usage on the **Usage** page.
- [ ] **Adjust spend limits.** With the Admin role, set monthly limits for the organization and its workspaces on the **Spend limits** page.
- [ ] **Check rate limits.** If they are too low, an Admin can ask for more with **Request higher limits** on the **Rate limits** page.
- [ ] **Review keys and access in AWS.** The Claude Console has no **API keys** or **Members** pages here. Manage keys in the AWS Console under **Claude Platform on AWS → API keys**, and manage access with AWS IAM.